**When Claude Tag does something in a channel, whose account is it on? And which tools can it reach?**

In a channel, Claude Tag has its own account. As for tools, it can use the ones your team has connected in that channel. When you plan a job for Claude Tag, look at what the team has connected in the channel where you are asking, since those are the tools it can draw on there. You hand it the job by writing to it in the channel or a thread, just as you would write to a teammate.